A team running a hotel booking assistant on the Claude API wants faster replies. They switch on one speed tweak, keep it, add a second on top, then a third. The third shows almost no gain, and a teammate wonders whether it would have looked better had it gone first.

That doubt is why a measured latency search, which weighs many changes on the project's eval, uses a fixed reference. Caching is settled first, and model, effort and thinking are swept together. Every other lever in the plan then gets one measurement against the baseline, meaning the current setup, and not against the pile of changes kept so far. The order of testing therefore doesn't decide the verdicts. The team should time each remaining tweak alone against the baseline, give it a status with a one-line reason, and test stacks later as combinations.